# Troubleshooting: `This Google credential was refused`

**Applies to:** Claude Desktop 18.57950.2 and later, deployed on 3P with Google Cloud's Agent Platform (formerly Vertex AI) and authenticating with a Google credentials file.

**Symptom:** Requests fail, and the details of the error contain `This Google credential was refused`.

**Cause:** These versions inspect a credentials file before they use it. A file is refused in any of three cases:

- `token_url` points outside Google's own services.
- `service_account_impersonation_url` points outside Google's own services.
- `universe_domain` holds something other than `googleapis.com`.

**What doesn't cause it:** Files written by Google's own tools pass. The `credential_source.url` address may belong to your identity provider. On macOS and Linux, the check is skipped for a file that only root can change, kept in folders that only root can write.

**Fix 1, list the host.** When `token_url` or `service_account_impersonation_url` names a host of your own organization, add that host to `CLAUDE_CODE_GOOGLE_CREDENTIAL_HOSTS` in the `env` of the device's Claude Code managed settings. Put commas between multiple hosts, and use `host:port` for any port other than 443. For a different `universe_domain`, the entry is `sts.` plus the domain. Be careful here: new managed settings can replace Claude Desktop's policy, sandbox included, so use the procedure named "Add a key to Claude Code managed settings".

**Fix 2, replace the file.** Set `inferenceCredentialHelper`, an executable that prints a token for the app to send as the bearer token, instead of the file. If `inferenceCredentialKind` is set, change its value to `helper-script`.